**Q: I'm trimming down our `.claude/approvals.yml`. Safe to remove `claude/code_review`?**

Keep it if you want automatic Code Reviews. In a Claude Approvals policy file, which sets who has to approve a GitHub pull request, `claude/code_review` should stay in a rule that matches the files you want reviewed. That is how automatic Code Reviews continue, both in observe mode (where the check shows what the policy would decide) and once you enforce the policy.

Both starter policies name it in a rule with `paths: ["**"]`. One uses it in an `override` condition, and the other lists it like this:

```yaml
advisory: [claude/code_review]
```

If you narrow that rule's `paths`, check that it still matches the files you want reviewed.